**Briefing: the Server4Agent plugin for Claude**

Server4Agent is a plugin listed in the Claude marketplace, and its purpose is to publish the apps that an AI builds. The listing opens with the line "Publish the apps your AI builds." It then names the kinds of work it has in mind: web pages, sites, APIs, bots and scheduled jobs. According to the listing, each of these goes live at its own URL, on a server that keeps it running.

The plugin comes in two parts, and their names differ only in capitalization.

The first part, Server4agent with a capital S, is a connector, meaning the piece that links to an outside service. It connects to mcp.server4agent.com.

The second part, server4agent in lowercase, is the component for building and hosting projects. Its description covers web pages, sites, apps, APIs, bots and scheduled jobs. It says these are built and hosted at a live URL on a persistent server, and it states what persistence means here: the server keeps them running after the conversation ends.

The plugin's headline and the description of the lowercase component make the same two claims. One is about address, since the finished work is reachable at a URL. The other is about duration, since a server continues to run that work. The component's wording is the more specific of the two on duration, because it ties the claim to the end of the conversation. The marketplace listing offers the plugin through an "Add to Claude" link.